**Model-under-test and the judge**

The model-under-test is the model inside the Claude app whose outputs an eval measures. The judge is the separate model call that grades those outputs. One rule links them: avoid using the exact model-under-test as its own judge. The rule holds whichever judge is preferred among `claude-haiku-5-5`, `claude-sonnet-5-6` and `claude-opus-5-6`. An app running on `claude-sonnet-5-6`, for example, would be graded by one of the other two.